**Troubleshooting: an MCP client detects missing resources on some servers but not others**

*Symptom.* A Model Context Protocol (MCP) client shows a clear "not found" message for certain servers, yet reports an unknown failure when other servers are asked for a resource that does not exist.

*Likely cause.* The client compares the JSON-RPC error code against one value only. In this Python helper, `response` is the parsed JSON-RPC reply to a request for a resource:

```python
def is_resource_not_found(response):
    return response.get("error", {}).get("code") == -32002
```

A check for `-32002` alone was already unreliable when SEP-2164, the MCP proposal that standardized this code, was created on 2026-01-28. Only 5 of the 10 MCP SDKs used `-32002` then, although it was the value the specification recommended. The proposal's migration path also told SDKs to move their resource-not-found code to `-32602` (Invalid Params), so a server on an updated SDK no longer matches the helper above.

*Fix.* Accept both values. SEP-2164 says that during the transition clients SHOULD handle `-32602` and `-32002` alike as resource-not-found:

```python
NOT_FOUND_CODES = {-32602, -32002}

def is_resource_not_found(response):
    return response.get("error", {}).get("code") in NOT_FOUND_CODES
```

*If some servers still slip through.* When the proposal was written, the Kotlin SDK returned `-32603`, the Python SDK returned `0`, and the Ruby and Swift SDKs left error handling to the server implementor. The two-code check does not match `-32603` or `0`, so a client should keep a generic error path as well.

SEP-2164 is Final and preserved as a historical record, so confirm present requirements in the current MCP specification and its changelog.